`metadata.version`, `metadata.product.vendor_name` and `metadata.product.name` are constants on every Open Cybersecurity Schema Framework (OCSF) event mapped from an Anthropic Compliance API Security posture activity. Their values are `1.6.0`, `Anthropic` and `Compliance API`. The `type_uid` attribute has no activity field behind it either, and is calculated as `class_uid * 100 + activity_id`.

```json
{
  "metadata": {
    "version": "1.6.0",
    "product": { "vendor_name": "Anthropic", "name": "Compliance API" }
  }
}
```